For offline tests of a cruise excursion app, a QA engineer needs canned Claude replies and has written both with a friendly sentence in them. Realistic fixtures for a Claude Messages API tool loop can look different. In Anthropic's example with `claude-opus-5-6`, the first response has no text block. It holds a `thinking` block with empty text and a `tool_use` block, which is the tool call:

```json
"content": [
  { "type": "thinking", "thinking": "", "signature": "EosnCkYICxIMMb3L" },
  {
    "type": "tool_use",
    "id": "toolu_01T1x1fJ34qAmk2tNTrN7Up6",
    "name": "get_weather",
    "input": { "city": "San Francisco" }
  }
],
"stop_reason": "tool_use"
```

Once the tool's result has been sent, the second response holds only the answer:

```json
"content": [{ "type": "text", "text": "Bring a windbreaker, sunglasses, and water." }],
"stop_reason": "end_turn"
```

Using this pair lets the engineer check that the app copes with a first reply that has nothing to display and shows text only after the second.